Local PHP development against Claude Managed Agents should not involve writing an API key into the code. The credential can instead come from outside the program, through an `ant auth login` profile or through one of two environment variables, `ANTHROPIC_API_KEY` and `ANTHROPIC_AUTH_TOKEN`. The Anthropic PHP SDK picks it up when, after `use Anthropic\Client;`, the client is built with an empty argument list: `$client = new Client();`.